**I think Claude has remembered something wrong about my lab. As far as I know its memory is hidden from me, so am I stuck with the mistake?**

You aren't stuck, because Claude's memory is visible and editable. Memory is the set of notes Claude takes on what you tell it and brings into later chats when the feature is on. Open Settings and find the memory section. There you can read what Claude has kept and edit it, which lets you correct the detail about your lab. If you can't locate the memory section, ask Claude where it is. These steps apply when memory is on; if it is off, or your institution has turned it off, you can skip them.